**I'm setting up the containers for our workers and apps on self-hosted Claude Managed Agents. Since agents call the model, I figured each one needs our model provider's credential. Should I pass it to all of them?**

No, only the server needs it. That secret is called the inference credential, and it authenticates the model calls that the server (`cma-server`) makes to your inference provider, the place where the model runs. The server runs the agent loop, so it is the component that calls the provider when an agent needs the model.

Your applications can go without it, because they reach the server with the server API key. Workers, which run the agent's shell and file tools in your sandboxes, don't need it either. They poll the server using an environment key.